**The sign-off question for an eval's grader**

"Would you have scored any of these differently?" is the sign-off question put to the owner of a Claude-powered app after a pilot, a small batch of cases graded by the eval's proposed method. A yes for even one case means the rubric (the grading criteria) isn't ready. The rubric is then revised and shown on a fresh batch, and this repeats until the owner's judgment and the grader's scores line up. The final version still needs an explicit yes.